Automatic archiving of a scheduled deployment in Claude Managed Agents (beta) follows from losing the agent that the deployment runs on its cron schedule. Archiving the agent archives the deployment within the same operation. Deleting the agent has a delayed effect: the next scheduled trigger finds the agent missing and archives the deployment then. A deployment run, the record normally written for a trigger attempt, is not created in either case.